An events coordinator at a nonprofit in Manila is planning a one-day developer gathering and wants to see how a recent AI conference balanced scheduled talks with hands-on help. She is especially unsure whether to make one-on-one time bookable or open to walk-ups.

Code w/ Claude 2026 Tokyo offers one arrangement to compare against. Its agenda combined Founder stage sessions, Builder stage sessions and a workshop, "Tool, skill, or subagent? Decomposing an agent that outgrew its prompt," led by Karan Sampath of Anthropic from 14:00 to 14:45 Japan Standard Time. Alongside the talks, demos and office hours ran all day, and the two were handled differently. Demos were drop-in: attendees could stop by between sessions. Office hours required signing up in advance.